**What to do about `thread_already_continued`**

Status 400 with `thread_already_continued` means that the response `id` given in `previous_message_id` has been continued before. On message threads, a beta feature of the Claude Messages API that stores the conversation server-side, an `id` accepts exactly one continuation. Send the request again with the thread's most recent response `id`. If that latest response never reached the client, replay instead, which means sending the full conversation in a new create request.